"Check what ran" is a step in the notebook of the knowledge-wiki quickstart in anthropics/claude-quickstarts. The quickstart builds its wiki as one Claude Managed Agents session running one dynamic workflow. A single message states the goal and names the agents, and the lead agent writes the workflow itself. Once the run is over, "Check what ran" asks the lead agent to print the workflow it wrote and places that printout beside the records the platform kept.